**Nine valid repositories and one unreachable one: what gets saved?**

None of them. If a Claude Tag Bundle update introduces ten repositories and the GitHub App can't reach one, the beta Claude Tag API (Claude Enterprise organizations only) stores no part of the request. The same happens if a new entry is outside a connected GitHub organization. These checks cover anything that a current read doesn't return in that list, including `acme/api` sent in place of `acme/*` and names copied from an earlier read. Update Bundle Repositories calls such an item an added entry.